More than $50,000 of equity in the sponsor is something a clinical investigator must report, as are other significant payments above $25,000 annually for services not directly related to the study. Two further items are listed without a dollar threshold: pay that depends on the study's outcome, and a proprietary stake in the product through a patent, trademark, copyright or licensing. Together these are the four disclosable financial interests listed by Anthropic's clinical-trial-protocol skill in the life-sciences repository.